# Who sets what on an organization webhook endpoint

In the Claude API's organization webhooks beta (beta header `webhooks-2026-10-07`), an endpoint is a URL where Anthropic sends events about your organization. The Admin API manages endpoints under `/v1/organizations/webhooks`. Its fields divide into those you supply and those Anthropic fills in.

```json
{
  "id": "wep_011CZkZDf8HnUq2mTxRbVn4s",
  "url": "https://example.com/anthropic-webhooks",
  "name": "Bucket alerts",
  "description": "",
  "enabled_events": ["external_storage.failed"],
  "state": "enabled",
  "disabled_reason": "",
  "created_at": "2026-10-20T19:00:00Z",
  "updated_at": "2026-10-20T19:00:00Z"
}
```

You choose the destination and the subscription. The `url` has to use HTTPS on port 443 and a public domain name, which rules out an IP address. No two enabled endpoints in the organization may have the same URL. The `enabled_events` array of strings names the event types to deliver, and a create request needs at least one entry. Both `name` and `description` are optional text for your own use.

Anthropic assigns the `id`, recognizable by its `wep_` prefix, and maintains `created_at` and `updated_at`. The `state` field has two values, `enabled` and `disabled`. When Anthropic has disabled an endpoint, `disabled_reason` explains why. In every other case that string is empty, as it is above.

One field is absent from the example. The `signing_secret`, which begins with `whsec_`, is generated together with the endpoint and is used to verify delivery signatures. It appears in only two responses: the one that creates the endpoint and the one that replaces the secret. Listing or getting endpoints won't show it, so save it somewhere secure when it is returned.

An organization is limited to 32 of these endpoints, and a disabled endpoint still occupies one of the 32.